**`effort_default` in a model entry**

`effort_default` is the effort level that a session on a self-hosted Claude Managed Agents server uses when its agent names none. It sits in the model's `models.settings` entry and must be one of that model's `effort_levels`, the list of accepted levels chosen from `low`, `medium`, `high`, `xhigh`, and `max`. With `effort_supported: true`, `effort_default` is required on a model that has no built-in default, and `effort_levels` is required on a model that has no built-in levels.